# How to Use the Parallel Plugin for Claude as a Developer

Several parts of the Parallel plugin for Claude are aimed at people who write code against Parallel's web-data products. The tasks below map to them.

**1. Prepare the command-line tool.** Use the `parallel-cli-setup` skill to install the Parallel CLI or upgrade an existing copy. The same skill handles authentication and checks the account balance.

**2. Move an existing integration.** If an application already gets web data from Exa, Tavily, Perplexity or Firecrawl, the `migrate-to-parallel` skill is the one to use. Its stated purpose is to migrate those integrations completely to the appropriate Parallel products while preserving how the application behaves.

**3. Build something new.** For apps and agents written on the Parallel API, turn to the `parallel-api` skill. It covers six parts of the API: Search, Extract, Responses, Task, Decisions and Monitor. Code can reach them through the `parallel-web` SDKs, which exist for Python and TypeScript, or through REST.

**4. Run CLI commands through the subagent.** The plugin includes `parallel-subagent`, which runs `parallel-cli` commands and returns their output. Keep its limit in mind when handing it work: it cannot read files.

Steps 2 and 3 are alternatives that depend on the starting point. A team replacing one of the four named providers begins with `migrate-to-parallel`, while a team with no prior integration begins with `parallel-api`.